Claude Managed Agents (beta) places a condition on the organization that uses it: for cloud sandboxes or self-hosted sandboxes, HIPAA readiness must not be enabled. A cloud sandbox is managed by Anthropic, while a self-hosted sandbox runs on infrastructure you control, and the rule covers both. This requirement stands next to two others, namely valid credentials and a beta header on each request.